`chatway-shopify-orders` is the skill in the Claude marketplace plugin Shopify Customer Support by Chatway that handles Shopify order, shipping and refund questions in Chatway. Its listed uses include "Where is my order?" conversations, unfulfilled orders, partial shipments, missing tracking and a missing order number. The plugin works with Chatway conversations and has no direct access to live orders.